`CMA_SERVER__API_KEY` supplies `server.api_key`, the server API key for self-hosted Claude Managed Agents. There is no default value, and what happens without one depends on `store.backend`, the setting that chooses where the server keeps its data. With `postgres`, the key is required, except when `auth.refuse_server_api_key` is `true`. With `memory`, leaving it unset makes the server generate a key, save it in a file, and write that file's path to the log.